Storm-alert summaries from a marine weather service will soon leave through a new gateway. The developer plans to swap the old address block for the new one in a single edit, then read the permitted list from the new gateway as a test.

Both parts of that plan are risky. With the IP allowlist Admin API (beta, header `admin-ip-allowlist-2026-10-22`), both ranges should stay listed until the move is done:

1. Add the new range and keep the old one.
2. Wait about 15 minutes, then confirm that the apps and traffic being moved work from the new range.
3. Move the traffic.
4. Remove the old range with a request from an address that stays on the list.

Calling `/v1/organizations/ip_allowlist` successfully proves nothing in step 2. Those endpoints follow a change within seconds, so the summary service itself has to be tested.